**How to embed a Zoom meeting in a React Native app, step by step**

These steps follow the typical flow in the React Native Meeting Embed guide of the partner-built Zoom plugin for Claude. Two tokens appear along the way. The SDK JWT is a token that the backend issues for the mobile client, and the ZAK is a token that the guide ties to starting a meeting as host.

**Step 1: issue the SDK JWT.** The flow opens on the backend, which issues an SDK JWT for the mobile client.

**Step 2: initialize the SDK.** The app calls `initSDK`.

**Step 3: enter the meeting.** The call depends on the user's role. An attendee joins through `joinMeeting`. A host starts the meeting through `startMeeting`, together with a ZAK.

**Step 4: manage the lifecycle and tear down.** The app handles the meeting lifecycle, and it calls `cleanup` during teardown.

The guide points to two of the plugin's skills for the details, in a set order. The first is `meeting-sdk/react-native`, which deals with the APIs of the React Native wrapper for the Zoom Meeting SDK and with platform setup. The second is `zoom-oauth`, which deals with backend handling of both the SDK JWT and the ZAK. The token skill bears on step 1, where the SDK JWT is issued, and on the host path of step 3, where the ZAK is used.